`strictKnownMarketplaces`, `blockedMarketplaces`, `pluginSuggestionMarketplaces` and `pluginTrustMessage` are Claude Code plugin marketplace keys that only a managed source can set. `strictKnownMarketplaces` controls which marketplace sources users can add and install plugins from. `blockedMarketplaces` is a blocklist of marketplace sources. `pluginSuggestionMarketplaces` lists the marketplaces whose plugins Claude Code may suggest to users in the terminal. `pluginTrustMessage` is a custom message appended to the plugin trust warning.